**Q: Our request hook blocks certain calls on the Claude Tag self-hosted Agent Proxy, so Anthropic learns nothing about them. That's how it works, isn't it?**

Not entirely. A request hook is installed on the machine of the self-hosted Agent Proxy (public beta, for self-hosted environments) and sees requests before the proxy sends Anthropic its check describing them. A request that the hook blocks or answers itself isn't sent to Anthropic.

Information about it can still arrive in two ways. What the hook returns goes to the session and can appear in the session's transcript. What Claude writes in the session, such as the command that made the request, also still reaches Anthropic. If that command contains the URL, blocking the request doesn't keep the URL from Anthropic.